**Q: No Approvals check, and Claude's comment says "More than one Claude organization is connected to this GitHub account". Can I sort that out with a new commit?**

A commit is the second step, and an admin has to act before it. To get the **Claude Approvals** check, which reports who still has to approve a GitHub pull request, find an Owner or Claude Ship admin of the Claude organization that should run Approvals. Ask that person to open **Organization settings > Claude Ship** (https://claude.ai/admin-settings/claude-ship) and click **Connect** next to the repository's GitHub organization. After they have connected it, push a commit to the pull request.